**Claude Models on Google Cloud (Anthropic managed) with Claude Desktop on 3P**

Claude Models on Google Cloud (Anthropic managed) is one of the providers that Claude Desktop on third-party (3P) mode can use for model inference. Google Cloud bills the usage under this option. Conversations are sent to Anthropic and are governed by Anthropic's Commercial Terms of Service. The option is distinct from Google Cloud's Agent Platform, for which Google Cloud governs data handling at the inference endpoint.